**Writing an inspection script for Claude Managed Agents in Ruby**

An on-call developer often needs to see the state of a Managed Agents setup without changing it. Four lookups in the Ruby SDK's beta namespace make up a useful script.

**Environments.** An environment is the configuration that a session names in `environment_id:`. `list` needs no arguments, and `retrieve` takes one environment's ID. The same namespace has `archive` and `delete`, which also take that ID, but an inspection script has no reason to call them.

```ruby
environments = client.beta.environments.list
env = client.beta.environments.retrieve(environment.id)
```

**Events.** Poll a session's events by listing them. Chaining `auto_paging_each` moves through the pages automatically, and every event has a `type` and an `id` to print.

```ruby
client.beta.sessions.events.list(session.id).auto_paging_each do |event|
  puts "#{event.type}: #{event.id}"
end
```

**Resources.** These are the items attached to the session, such as files. A memory store entry has no `id`, so skip it before printing. The comparison uses the Symbol `:memory_store`.

```ruby
listed = client.beta.sessions.resources.list(session.id)
listed.data.each { |entry| puts "#{entry.id} #{entry.type}" unless entry.type == :memory_store }
```

**Files.** Pass the session ID as `scope_id`, along with the `managed-agents-2026-04-01` beta in `betas`. To keep a local copy of one file, download it by ID, read the returned content and write it with `File.binwrite`.

```ruby
files = client.beta.files.list(scope_id: session.id, betas: ["managed-agents-2026-04-01"])
content = client.beta.files.download(files.data[0].id)
File.binwrite("output.txt", content.read)
```